**Cleaning up old KMS keys. One of them is the customer-managed key on our Claude API default workspace. How bad is deleting it for organization webhooks?**

The damage can't be undone. Organization webhook endpoints (beta) are stored in your default workspace, and an endpoint depends on that workspace's customer-managed encryption key once the key has encrypted its `name`, `description`, or signing secret. While Anthropic can't use the key, deliveries and get and delete requests fail for dependent endpoints, list requests fail if any endpoint is dependent, and create, update, and replace-secret requests usually fail for all endpoints.

When the key is only temporarily unusable, deliveries resume once Anthropic can use it. Deleting the key in your key management service (KMS) makes all of these failures permanent, and you can't create another organization webhook endpoint.